Eligibility for the Plugins API, Anthropic's set of endpoints for inventorying and managing an organization's plugins, depends on the type of organization. Claude Enterprise organizations are the only ones that can use it. A Claude Platform organization, meaning one run through the Claude Console, is excluded. So is any organization that has HIPAA readiness enabled. Whether a team can list, upload or delete plugins through these endpoints therefore depends on having the Enterprise plan and not having HIPAA readiness enabled.